# Worked example: a codebase audit with a Claude Managed Agents dynamic workflow

A developer wants a Claude Managed Agents session to audit a large repository, module by module. The job has many pieces that can be examined in parallel, which makes it a fit for dynamic workflows, part of the multiagent orchestration beta. The same reasoning applies to migrations, deep research, cross-checking, and most other work that calls for more than one agent.

**Before the session.** Each agent in a run consumes tokens, so the developer sets a session budget. It caps what the session spends, runs included. The amount is given in cents, so "500" means $5 and a $20 cap is "2000".

**Starting the audit.** The agent writes a workflow: a program that runs many agents in phases and combines their results. Here, one phase might review the modules and a later phase might cross-check the findings. The workflow can define those agents itself or pick them from a list that the developer gave. The server executes the program in the background as one workflow run.

**During the run.** The program moves context and results from one agent to the next, with no direct involvement from Claude. The main session thread is therefore free to talk with the user. When the user asks how far the audit has come, the agent can check in on the run, or on several running workflows, and report progress. The developer follows the phases and can read any thread in the run.

**Afterward.** The server has archived each of the run's threads by the time the run ends. The agent has no way to send follow-up messages to them, even if one reviewer's finding raises a question.